**The manager-style quiz after a Claude.ai sales report**

A manager-style quiz is a follow-up prompt to use after Claude has generated a sales report in Claude.ai. The user writes something like: "Quiz me on the findings from this report like your manager. In addition to just the numbers, test me with questions about trends, what's driving them, and why it matters." Claude then questions the user on the findings, which checks that they have absorbed the analysis and understand the overall picture.